Before writing a database migration, a data engineer at a regional bus operator needs to know which columns a staff table should have. The table will mirror the members of the company's Claude Enterprise (claude.ai) organization.

The Admin API's list-members call, `GET /v1/organizations/users`, shows the shape:

```json
{
  "data": [
    {
      "type": "user",
      "id": "user_01AbCdEfGhIjKlMnOpQrSt",
      "email": "jane@example.com",
      "name": "Jane Smith",
      "role": "user",
      "added_at": "2026-06-12T09:14:03Z"
    }
  ],
  "has_more": false,
  "first_id": "user_01AbCdEfGhIjKlMnOpQrSt",
  "last_id": "user_01AbCdEfGhIjKlMnOpQrSt"
}
```

Every entry in the `data` array is one member, with `type` set to `"user"` and the fields `id`, `email`, `name`, `role` and `added_at`. Those become the columns. The three top-level fields `has_more`, `first_id` and `last_id` describe the page of results rather than a person, so the sync job uses them for paging and leaves them out of the table.